**`{"type": "self"}` carries no web configuration**

```json
{"type": "self"}
```

This entry can appear in the `predefined_agents` list of `subagents` in a Claude Managed Agents (beta) multiagent session. It has no web settings of its own. For the `web_search` and `web_fetch` tools, it follows the current settings of the session's agent, meaning the agent that the session runs. Those settings include the domain lists `allowed_domains` and `blocked_domains`, along with `max_content_tokens` and `user_location`.